A bicycle repair shop owner, Daniel, wants to track each job from drop-off to pickup. He assumes that tools for modeling a business are meant for sales teams and for managers who set company goals, and he wonders whether a workshop like his is in scope at all.

The listing for the Fibery plugin in the Claude marketplace names his kind of work directly. It gives the range of what can be set running in Fibery as "from sales and OKRs to repair orders, production queues and volunteer programs." Repair orders appear on that list beside the office processes, and shops are among the organizations the listing addresses, along with companies, teams and clubs. To proceed, Daniel adds the plugin with the "Add to Claude" button on claude.com and describes how his shop works, which is the input the listing asks for.